**How does my client learn whether it has the go-ahead for a custom tool call in Claude Managed Agents? Do I look up the tool's policy myself?**

Read `evaluated_permission` on the `agent.custom_tool_use` event, the event that asks your application to run one of its tools. A value of `allow` means you may run the call. A value of `ask` means you first send a `user.tool_confirmation`, and you execute the tool only if your answer was an approval. A denied call is not run.

Two deployments need an extra step. On Amazon Bedrock and on a self-hosted Claude Managed Agents server, the events have no `evaluated_permission` unless at least one custom tool of the agent sets `permission_policy`, so set it on one there.